A team adopting Anthropic's On-Call Kit does not write its triage references from scratch: the Mine phase of `oncall-setup` drafts them from that team's past incidents. To show the structure those drafts follow, the anthropics/oncall-kit repository includes a worked example about failing CI tests. Its incident numbers, its tallies and the rest of its text are invented for illustration, and it tells readers "Everything below is fictional example content — replace it." That example lives at `skills/triage/references/test-failures.md`.